A shopping assistant on the Claude Messages API might keep the same tool definitions for months while its product context is replaced each morning. Caching those two sections separately calls for two markers, one where the tools end and one where the daily context ends. Finer control over precisely which content is cached is another motive for using more than one. In Claude prompt caching such a marker is called a cache breakpoint, it is set with `cache_control` on a content block, and the maximum is 4.